**From individual setup to one-time setup for Claude in Slack**

Each user used to set up Claude in Slack individually by linking a personal claude.ai account. That per-user step is no longer how `@Claude` gets set up for a team. An Owner now handles setup once, pairing the Slack workspace in the Claude console and adding connections such as GitHub, since those don't carry over from users' linked accounts. This admin-side arrangement belongs to Claude Tag, the version that replaces the earlier app. Existing account links remain and continue to run one-to-one direct messages.